**A workshop designed for a whole room on one API key**

One API key is meant to serve an entire room in this Code with Claude workshop from Anthropic. Participants face a Streamlit on-call dashboard showing three open pages beside an offline SRE Agent panel. The work is divided: the person decides the judgment calls while Claude Code completes the file `agent.py` part by part. Its title is "Ship Your First Managed Agent", kept in the `ship-your-first-managed-agent/` directory of `anthropics/cwc-workshops`.